Updating 50 form fields in a PDF from a spreadsheet leaves room for mistakes such as references to non-existent fields, conflicting values or missed required fields. An Agent Skill that guides Claude through work like this should check the work as part of its workflow. For critical operations, the Skill should include validation or verification steps. For tasks where quality is critical, it should include feedback loops.